# Worked Example: Checking a Suspicious Text and Link with McAfee in Claude

Suppose a person receives a text message about a missed parcel delivery. The message contains a link, and the person is unsure whether to open it. This example follows that case using McAfee's listing in the Claude marketplace on claude.com, which is billed as "Instant scam protection for messages, links, and more".

**Step 1: Hold off on clicking.** The listing says that McAfee puts real-time scam detection directly inside Claude so that users know what to trust before they click. The person leaves the link unopened for now.

**Step 2: Share the item.** Texts and links are both among the things that the listing invites users to share. Suspicious emails and social messages are the other two. The person shares the text, link included, in a chat with Claude.

**Step 3: Know which tools exist.** Three tools appear on the McAfee listing:

| Tool | What its name refers to |
|---|---|
| `check_text_for_scam` | a text |
| `check_website_url` | a website's URL, meaning its address |
| `check_email_for_scam` | an email |

Going by the names alone, the parcel message corresponds to `check_text_for_scam` and its link to `check_website_url`. Had the same notice arrived by email, the matching name would be `check_email_for_scam`.

**Step 4: Read the result.** By the listing's account, sharing a suspicious item yields instant analysis, a clear explanation of the risk, and guidance on what to do next. The person reads the explanation and the guidance before deciding what to do with the message and its link.